A newly hired buyer needs a shortlist of suppliers for a stamped part, but the plant's approved supplier table is nowhere to be found. She wants to know whether Claude can still suggest who to ask. With the supplier-quote-request skill from the Claude for Manufacturing plugin in anthropics/claude-plugins-official, it can, with a warning attached. When the approved supplier table is unavailable, candidates are drawn from ERP vendor records only, and every one of them is flagged as not confirmed approved. If neither source is available, meaning no approved table and no ERP vendors, Claude uses the suppliers the buyer names and labels them the same way, as not confirmed approved.